**Settings levels with no identifier inside them**

Not every settings level in the Anthropic Terraform provider's `anthropic_beta_claude_tag_slack_workspaces` data source (public beta) contains a field to read. `slack_channel`, for instance, carries a `slack_channel_id`, and `slack_workspace` carries a `slack_workspace_id`. Two of the levels that record the origin of the `enabled` and `environment_id` settings have nested schemas with nothing listed in them. In `items.sources.enabled` and `items.sources.environment_id` alike, those two are `default` and `slack_default`.

```
items.sources.enabled.slack_channel.slack_channel_id   # has a field
items.sources.enabled.slack_default                    # no fields listed
items.sources.enabled.default                          # no fields listed
```